Worldwide routing by AWS is what a developer permits by using the listed Amazon Bedrock ID for Claude Opus 5.6. Requests that have to remain within one geography need the prefix of that geography, and a prefix used with an earlier model might not be one that Claude Opus 5.6 takes; verify this ahead of the switch. The routing behavior comes from the `global` prefix in `global.anthropic.claude-opus-5-6`, the ID for `InvokeModel` and `Converse` calls on `bedrock-runtime`. Bedrock alone departs from the `claude-opus-5-6` listed for every other platform.